An organization on a GCC High or DoD tenant needs the local Microsoft 365 connector in Claude Desktop on 3P to sign in and read data through that cloud's Microsoft Entra and Microsoft Graph hosts. The setting that does this is `azureCloud` in the connector's `managedMcpServers` entry: `us-gov-high` for GCC High and `us-gov-dod` for DoD. Plain GCC is the exception. A Microsoft 365 GCC tenant should not pick either government value and should leave the field at `global`, which also applies when the field is omitted.

```json
"azureCloud": "us-gov-dod"
```